At a legal aid office, a staff member helping small nonprofits answers to a supervising attorney, and she has no corporate approval ladder to describe. The cold-start interview skill, which sets up the corporate-legal plugin in Anthropic's anthropics/claude-for-legal repository, branches its escalation questions by practice setting. For legal aid and clinic users it tells Claude to use a supervision-model framing: who supervises, and when does a matter go up to the supervising attorney? For government users, Claude is to adapt the question to the approval chain inside the agency or office. In-house, midsize and large-firm users get the standard escalation chain question in Part 1, the company profile. She reaches her branch by choosing "Government / legal aid / clinic" when `/corporate-legal:cold-start-interview` asks for her practice setting.